For a Google Cloud project, type the project ID rather than the number displayed on the **Linked accounts** page when you grant access again after a failed refresh in the Verification Portal for Claude Platform. On any cloud, you re-enter the same account through **Link account**, carry out the setup the portal presents, and finish with **I’ve granted access** followed by **Verify**. Seeing “Account limit reached” after clicking **Next** means contacting Anthropic support and explaining that this account is already linked.